Custom roles in a Claude Enterprise organization control whether a member can use Projects, the public beta Claude Code feature where Claude coordinates tasks as threads. A member on a custom role needs six permissions, turned on in the role at **Organization settings > Roles**. The Chat section holds four of them: **Chat**, **Code execution and file creation**, **Chat and Cowork unified**, and **Projects**. The Claude Code section holds the other two: **Claude Code** and **Claude Code cloud sessions**. Those two are required for members on a **Standard** or **Chat** seat as well.